Lena is debugging a support agent and wants to log why it chose each lookup. The reasoning entries appear in the response, but their text is blank.

On Claude Sonnet 5.5, the `display` setting of adaptive thinking defaults to `"omitted"`, which returns thinking blocks with empty text. Setting it to `"summarized"` in the Claude API request puts a readable summary of the reasoning in `block.thinking`, along with a `signature`. Using the Anthropic Python SDK:

```python
response = client.messages.create(
    model="claude-sonnet-5-5",
    max_tokens=16000,
    thinking={"type": "adaptive", "display": "summarized"},
    output_config={"effort": "xhigh"},
    tools=tools,
    messages=messages,
)
for block in response.content:
    if block.type == "thinking":
        print(block.thinking, block.signature)
```

The signature is cryptographic and covers the full, unsummarized reasoning. In the Claude Cookbook example, both the thinking block before the tool calls and the one after the tool results had one. Lena must pass these blocks back unchanged on follow-up requests, since a block whose signature doesn't verify is rejected with a 400.